**Runbook: switching off a single MCP tool with Terraform**

Use this procedure when an agent in Claude Managed Agents (beta) is managed through the Terraform provider and one tool from its Model Context Protocol (MCP) server should no longer be available. The example removes `delete_repository` from a server declared as `github`.

**Step 1. Get the tool's name.** Use the bare name exactly as the MCP server reports it, such as `delete_repository` or `list_issues`. The server is already identified by `mcp_server_name`, so the `configs` entry carries the tool name alone.

**Step 2. Open the `anthropic_beta_agent` resource.** MCP tool settings belong in its `tools` argument, inside an `mcp_toolset` object.

**Step 3. Add one disabled entry and leave `default_config` out.**

```hcl
tools = [
  {
    mcp_toolset = {
      mcp_server_name = "github"
      configs = [
        { name = "delete_repository", enabled = false },
      ]
    }
  },
]
```

This is a denylist. The named tool is off, and everything else that the server exposes remains enabled.

**Step 4. Check whether the resource is already an allowlist.** If the toolset contains `default_config = { enabled = false }`, tools are off unless they are listed with `enabled = true`:

```hcl
mcp_toolset = {
  mcp_server_name = "github"
  default_config  = { enabled = false }
  configs = [
    { name = "get_issue", enabled = true },
    { name = "list_issues", enabled = true },
  ]
}
```

In that form, a tool that is missing from `configs` is already unavailable. To withdraw a listed tool, delete its line and keep `default_config` in place, because removing `default_config` would enable every tool that is not explicitly disabled.